**With a Bedrock bearer token in C# or Go, where do I specify the AWS region?**

In both Anthropic SDKs, the region travels in the same object as the token, and that object goes to the client for Claude on Amazon Bedrock. C# has a dedicated credentials type:

```csharp
var client = new AnthropicBedrockClient(
    new AnthropicBedrockApiTokenCredentials
    {
        BearerToken = "your-bearer-token",
        Region = "us-west-2",
    }
);
```

Go uses AWS's `aws.Config`, with the token wrapped in a static provider:

```go
cfg := aws.Config{
	Region:                  "us-west-2",
	BearerAuthTokenProvider: bedrock.NewStaticBearerTokenProvider("your-bearer-token"),
}
client := anthropic.NewClient(
	bedrock.WithConfig(cfg),
)
```

The token takes the place of AWS credentials. When either client calls a model numbered 4.6 or lower, pin the last major SDK version before API version `2026-10-21`, which those models don't support on Bedrock.